**In review** is the status that an Enterprise Frontier Safeguards (EFS, in beta) application shows on its page in Anthropic's Verification Portal after a company submits it from a software vendor's link. A different outcome is possible at submission: a message may say that the organization isn't eligible yet. In that case the portal did not send the application, and no decision will follow.